Picture Claude requesting an edit to `utils/helpers.py` when that file isn't on disk. Your application can't view or change it, so it answers in a `user` message that names the problem, points back to the call through `tool_use_id`, and sets the error flag. That reply is a `tool_result` with `"is_error": true`, the format for reporting a missing file to the Claude API's text editor tool (`str_replace_based_edit_tool`).

```json
{"role": "user", "content": [{"type": "tool_result", "tool_use_id": "toolu_01A09q90qw90lq917835lq9", "content": "Error: File not found", "is_error": true}]}
```